**Q: Since the computer use tool has built-in injection scanning, can I drop the VM and the domain allowlist?**

Keep both. With Claude's computer use tool, classifiers automatically scan what the tool returns, such as screenshots, looking for potential prompt injections, meaning instructions embedded in content that Claude views. On flagging one, they steer the model to check whether the instruction really came from you before it acts. This is an extra layer of defense, and the other precautions remain important with it in place. Continue to use a dedicated virtual machine or container with minimal privileges, withhold sensitive data such as logins, limit internet access to allowlisted domains, and have a human confirm consequential decisions and tasks that need affirmative consent.